**The Orchestrator Pattern in Claude Managed Agents**

Many agent workloads contain two unequal jobs: a little planning and judgment, and a great deal of mechanical reading. The orchestrator pattern assigns each job to a different model. In Claude Managed Agents, used through the beta `client.beta` namespace of the Python SDK, the cheapest useful form of this pattern is a team of two models. The orchestrator is a frontier model with no tools of its own, only a `multiagent` block that lists the worker. The worker is a cheap model scoped to the web tools, `web_search` and `web_fetch`. Workers read pages in their own parallel context windows and send distilled findings back, and the orchestrator writes the final answer.

The Claude Cookbook notebook on this pattern, published July 2, 2026, pairs a `claude-fable-5-1` orchestrator with `claude-sonnet-5-5` workers and compares the team with a single frontier agent held to the same verification standard. Its reported results come from the authors' runs, made before the notebook moved to the `multiagent_20261001` type. On those runs the team and the solo agent read nearly the same amount. Two things differed: the rate at which the reading was billed, and the shape of the work. The team's twenty lookups ran as parallel worker threads at the cheap rate, whereas the solo agent worked through them one after another in a single frontier-priced context. Between 84% and 98% of the team's input tokens were billed at the worker rate.

Web research is only the example. Document review and log triage have the same read-heavy, coverage-shaped profile, so the same division between a frontier planner and cheap readers suits them too.